The response's `auth` object, returned when you create a `wag` credential for workload authorization grants (a request-only Claude Managed Agents beta on the Claude API), repeats your settings and adds `issuer`:

```json
{
  "type": "wag",
  "mcp_server_url": "https://mcp.example.com/mcp",
  "aud_tenant": null,
  "scope": "tickets:read",
  "issuer": "https://identity.anthropic.com/issuers/iss_abcdefghijklmnopqrstuv"
}
```

Here `aud_tenant` is `null` because it wasn't set. The issuer identifies your organization in every grant and is identical across all your `wag` credentials. It doesn't open in a browser. Register the full URL with the MCP server's authorization server, and give your agents access there.